**Having Okta create, update and deactivate Claude users**

For Okta to create, update and deactivate Claude accounts, three To App options must be enabled in the Okta app for Claude: Create Users, Update User Attributes, and Deactivate Users. A working connection comes first. On the Provisioning tab, the admin clicks "Configure API Integration," checks Enable API integration, and fills in the SCIM Base URL and API Token supplied by the WorkOS setup flow in Claude's Identity and access settings. Clicking "Test API credentials" verifies them before saving. This configuration is SCIM provisioning, offered only to Enterprise plans and eligible Console organizations.